A contract summary written for a business stakeholder starts with a work-product header, and the correct wording depends on the role of the person using the tool. In Anthropic's claude-for-legal repository, the header text lives under `## Outputs` in `~/.claude/plugins/config/claude-for-legal/commercial-legal/CLAUDE.md`, while `## Who's using this` covers the user role that determines which version applies. Placing that header at the top of the summary is an instruction in the commercial-legal plugin's `stakeholder-summary` skill, whose template marks the spot like this:

```markdown
[WORK-PRODUCT HEADER — per plugin config ## Outputs]
```